The Clio plugin gives Claude search access to Clio Library. Three kinds of legal material can be searched there: case law, legislation and commentary. Beyond searching, the plugin lets Claude read the full text of any decision or statute. Using it requires Clio Work, and the available features and jurisdictions vary with the user's plan.